**Starring or archiving doesn't preserve a local Cowork task**

A member who stars or archives a Cowork task in Claude Desktop has not protected it from automatic deletion once their Claude Enterprise organization has the HIPAA configuration. What matters is activity, which means opening the task or running it. Task folders for background sessions created by Dispatch are treated differently and remain until an administrator removes them. Other Cowork (local mode) tasks are deleted by Claude Desktop after staying inactive for more days than the `cleanupPeriodDays` setting allows.